Delegation felt like one more ability, so the developer of a sailing-charter planner appended his helper settings to the agent's list of tools, right after the toolset.

In Claude Managed Agents (beta), those settings go one level up. `multiagent` is a top-level field of `agents.create()` and `agents.update()`, a sibling of `name`, `model`, `system` and `tools`. It is not a tool and has no place inside `tools[]`. The coordinator (the agent that delegates) declares its roster of helpers there. With the Python SDK:

```python
planner = client.beta.agents.create(
    name="Charter planner",
    model="claude-opus-5-6",
    system="Delegate marina comparisons to the marina researcher.",
    tools=[{"type": "agent_toolset_20260401"}],
    multiagent={
        "type": "multiagent_20261001",
        "subagents": {"type": "enabled", "predefined_agents": [marina_researcher.id]},
        "workflows": {"type": "disabled"},
    },
)
```

He disables workflows here because the charter company asked to keep costs down. The SDK sets the `managed-agents-2026-04-01` beta header automatically. Amazon Bedrock takes only the older `coordinator` type in this field.